**Which goes first, the PDF or the prompt?**

The PDF does. For the best results from Claude's PDF support, the file precedes the instruction, and both sit in the same user turn. In Python that means a two-item `content` list, a `document` block followed by a `text` block, passed to `client.messages.create`. This example refers to a PDF already uploaded through the Files API as `file_upload`:

```python
content = [
    {"type": "document", "source": {"type": "file", "file_id": file_upload.id}},
    {"type": "text", "text": "Summarize the tables in this report."},
]
message = client.messages.create(
    model="claude-opus-5-6",
    max_tokens=1024,
    messages=[{"role": "user", "content": content}],
)
```